**`sshConfigs` in `.mobileconfig`, registry policy and bootstrap formats**

`sshConfigs`, the Claude Desktop key that defines ready-made SSH connections, is an array whose form depends on how it is delivered. A `.mobileconfig` profile or a registry policy carries the array written as a JSON string. A bootstrap response, which is the configuration that a bootstrap server returns, carries the key nested in the `codeSurface` object. In a bootstrap response, `sshConfigs` also counts among the keys that require user consent.